**`execution_identity` (Managed Agents agent on Amazon Bedrock)**

`execution_identity` names the IAM role that a session of a Claude Managed Agents agent on Amazon Bedrock (beta) can take when the create-session request names no role. It is written as an object:

```json
{"type": "aws_role", "role_arn": "<role ARN>"}
```

The field does not limit which roles the agent's sessions use, because a create-session request can name another role. Create Agent (`POST /anthropic/v1/agents`) requires it, and only a caller that signs in as an IAM role can send a role.